**How to build an internal app with the Millentic connector for Claude**

The Millentic connector in the Claude marketplace lets users create internal apps without a development team. Such an app is called a Millentic Interface. The steps below follow Millentic's marketplace listing.

**1. Have a Millentic account.** The connector requires one. It is built for finance and operations teams who need reliable numbers and want control of their reporting, and app building sits alongside its other uses: querying business data and building dashboards and automations.

**2. Describe what is needed.** Tell Claude what the app is for. The listing offers three examples: an order follow-up tool, a supplier portal, and a stock overview for the warehouse. Claude builds the result as an Interface.

**3. Decide what the app should contain.** An Interface runs on the company's live data and follows the company's brand. It can include forms, and it can trigger automations.

**4. Choose the audience.** An Interface can be shared with the team. It can also be opened to guests from outside the company, who are given access to only what they should see.

**5. Keep two account-level conditions in mind.** The listing states that every change follows the permissions of the Millentic account, and that resources keep a full revision history.